**Welcome note for analysts who ask Claude about engineering reports**

Our internal tool sends your PDFs to `claude-opus-5-6` through the Claude API. Knowing what the model receives will help you write better questions.

Claude gets two things for every page. One is the text that the system extracts from it, and the other is an image of the whole page. So you aren't limited to asking about paragraphs. A wiring diagram, a load-test chart or any other visual element is open to questions as well. In its answer, Claude uses the document's contents where they are relevant and may combine what is written with what is pictured. A request such as "Does the trend in the chart agree with the summary paragraph?" calls on both.

To direct Claude to a particular page, give the logical page number, which is the number that your PDF viewer shows. Open the file, find the page and copy that number into the prompt.

The condition of the file matters too. Before submitting a report, check these points:

- The fonts are standard ones.
- The text is clear and legible.
- Every page is rotated to its upright orientation, including wide drawings that were saved sideways.
- A very large report is split into chunks when needed. Dense files with small print, complex tables or heavy graphics can fill the context window before they reach the page limit.

PDF support relies on Claude's vision capabilities, so it has the same limitations as other vision tasks.